Three tool names are left over once the tools for links, click analytics, custom domains and webhooks have been set aside: `test_authentication`, `ping` and `list_workspaces`. They complete the tool list of the connector that brings Linkly, a platform for managing short links and analyzing their clicks, into Claude through its marketplace listing.